**Q: I assumed a roster in Claude Managed Agents works as an allow-list, so the coordinator can only use the agents I name. True?**

Only after you turn off one default. On the `multiagent_20261001` type (beta), `subagents.inline_agents` is on unless disabled, and it lets the coordinator delegate to agents it defines itself in addition to the listed ones. Those inline agents run on the coordinator's model with all of its tools, which defeats a roster meant to pin cheaper workers or narrow tool sets. Disable it like this in Python, where `reviewer` is a stored agent:

```python
"subagents": {
    "type": "enabled",
    "predefined_agents": [reviewer.id],
    "inline_agents": {"type": "disabled"},
},
```

When dynamic workflows are on, do the same under `workflows`, listing the workers in `workflows.predefined_agents`.